A technical writer named Owen keeps a skill on his laptop that tells Claude how to format release notes. In his Claude project the threads ignore it, so he pastes the formatting steps into every task.

The pasting isn't needed. In Projects (public beta on Pro, Max, Ultra, Team and Enterprise), Claude starts a thread for each task, and threads that run as cloud sessions can't see skills installed only on Owen's machine. What they do load are the skills enabled for his claude.ai account. Once Owen enables the release-notes skill there, the project's cloud threads load it.

One exception applies: some threads in a self-hosted environment don't load account skills. Skills committed under `.claude/` in a repository are a separate route. Cloud threads load those from every repository, except in certain cases such as threads started before October 1, 2026.